**After an update, Claude started running some connector lookups without asking me. I thought every MCP call needed approval. Is something broken?**

Probably not. Starting with version 20.3155.0, Claude Desktop on 3P lets Claude use some read-only tools with no prompt in tasks, chats, and scheduled tasks in the Claude tab.

Three conditions all have to hold. The tool has no entry in the server's `toolPolicy`, the administrator's per-tool approval settings. Its server marks it as read-only. And the server is one that Claude Desktop recognizes: certain Microsoft 365 servers, Google's own servers, or servers that particular vendors such as Slack and Notion run themselves. On any other server, read-only tools follow the same approval rules as that server's remaining tools.